`comment-for-team` is one of the skills in MakeBox's Conversations & SMS for GoHighLevel plugin on the Claude marketplace. It adds an internal comment to a GoHighLevel conversation, visible only to the team. If the user wants, the comment can mention a colleague. Its description says to use it when someone says to tell the team or to add an internal comment.